**Q: `claude mcp add` refuses a local server that's on our `allowedMcpServers` list. Why?**

Claude Code's `claude mcp` commands, such as `claude mcp list`, can use an out-of-date stored copy of your Enterprise Admin Console settings. On a computer whose managed settings name your organization, these commands can ignore the `allowedMcpServers` list in your console JSON. While **Allow local MCP servers** is off, `claude mcp add` can then refuse a local server even though it's on that list. Setting `enforceAnthropicSignIn` in the computer's managed settings makes `claude mcp` commands download your settings first. Don't set it on a computer that also runs Claude Desktop on your provider, and note that without `forceLoginOrgUUID` or `allowedAdminConsoleOrgUUIDs` it stops sessions from starting on a cloud provider or custom base URL.